**Q: Our company's LLM gateway seems to block the server's review for Claude Code's auto mode, and actions keep getting denied, including in our `-p` scripts. What can we do?**

The real fix belongs to whoever runs the gateway or proxy: ask them to pass the review request and the results through. Server-side review travels with the session's model requests, and Claude Code denies an action when the server's verdict doesn't arrive in readable form.

Until the gateway is fixed, switch to Manual mode if auto mode denies actions. Manual mode, whose config value is `default`, asks you before most edits, shell commands, and network access. Sessions such as `-p` runs can't prompt you, so for those also add allow rules, the permission rules that pre-approve tools, for the actions you want Claude to take.